**Closing the server connection even after an error (Ruby MCP client)**

Whether the chat ends normally or an exception escapes, the Ruby MCP (Model Context Protocol) tutorial client releases its connection to the server. An uncaught error is reported as "Error: " plus its message, and the process exits with status 1. Ruby's `ensure` clause runs in both cases, and it calls `client.cleanup`, the method that executes `@transport&.close`.

```ruby
begin
  client.connect_to_server(ARGV[0])
  client.chat_loop
rescue => e
  puts "Error: #{e.message}"
  exit 1
ensure
  client.cleanup
end
```